**`_meta.ui.resourceUri`**

In MCP Apps, the interactive interfaces that Model Context Protocol (MCP) hosts render in the chat, `_meta.ui.resourceUri` is a field in the tool description. Its value points to a `ui://` resource that holds the tool's interface:

```json
{
  "_meta": {
    "ui": {
      "resourceUri": "ui://..."
    }
  }
}
```

Here `ui://...` stands for the server's own resource address. The host can preload this resource before the tool is even called. Preloading enables features such as streaming tool inputs to the app.